After switching both `organization_id` and the credentials of the Anthropic Terraform provider to a different organization, Terraform may plan to recreate a resource there. This can happen for RBAC groups and their members, for resources created by an earlier version and not updated since, and whenever `organization_id` is set to `unchecked`, because the provider is unable to check ownership in those situations. Otherwise the run halts with the message `Resource belongs to another organization`.